On his first week as a junior compliance analyst, a graduate opens his queue and finds a long list of trades and employee messages marked for attention. He asks a colleague whether the firm really has this many problems.

It most likely does not. The items come from surveillance systems, which flag trades and messages that might break a rule. Anthropic's guide "The AI investment firm" notes that most of these flags turn out to be false alarms. That is the background for one use of Claude in the guide: Claude reads each flagged item, rates how likely it is to be a real problem, and drafts a recommendation to close or escalate it, giving its reasons. The compliance officer then decides from that write-up.